**MCP Apps prerequisites**

MCP Apps, the interactive UI applications of the Model Context Protocol (MCP), have one stated software requirement for development: Node.js 20 or higher. Experience with the MCP TypeScript SDK is helpful as well, because it makes the server-side patterns of an MCP App easier to understand. Node.js at version 20 or above is needed, while the TypeScript SDK background is an aid to understanding.